Nightly code-review comments don't need to appear word by word, so a developer moving a repository-scanning bot off live Claude calls wants to reuse its existing request bodies in bulk. Those bodies set `stream` and `fallbacks`, and the bot relies on web search.

The Message Batches API, which processes Messages requests asynchronously, supports nearly all Messages API features, including most beta features. Server tools such as web search work in batch requests too. A small set of parameters is not supported:

- `stream`
- `speed`
- `fallbacks`
- `server_timeout_minutes`
- `max_tokens: 0`

Async tools are also unavailable in batches.

For this bot, the developer removes `stream` and `fallbacks` from each request, confirms that `max_tokens` is not 0 and that no async tools are used, and keeps web search.